**Invoices and Subscriptions in the PayPal MCP Server: A Comparison**

The PayPal connector appears in the Claude marketplace under the tagline "Access PayPal payments platform" and can be added to Claude. It is the PayPal MCP server, which enables AI agents to interact with the PayPal platform. Two of the tool groups in its listing, invoices and subscriptions, differ in size and in the actions that their names cover.

| Action in the name | Invoice tools | Subscription tools |
|---|---|---|
| Create | `create_invoice` | `create_subscription`, `create_subscription_plan` |
| List | `list_invoices` | none listed |
| Get | `get_invoice` | none listed |
| Send | `send_invoice`, `send_invoice_reminder` | none listed |
| Cancel | `cancel_sent_invoice` | `cancel_subscription` |
| Generate | `generate_invoice_qr_code` | none listed |

Seven tools concern invoices and three concern subscriptions. Both groups include tools for creating and for canceling, and those are the only two actions that they share by name.

The invoice group separates creation from sending: `create_invoice` and `send_invoice` are distinct tools, and `send_invoice_reminder` is listed alongside them. Its cancellation tool, `cancel_sent_invoice`, refers by name to an invoice that has been sent. A further tool, `generate_invoice_qr_code`, is the only one in either group whose name mentions a QR code.

On the subscription side, the names distinguish a subscription from a subscription plan. Each has its own creation tool, `create_subscription` and `create_subscription_plan`, and the single cancellation tool is `cancel_subscription`.